**Same path, different method: editing versus removing a key registration**

Editing and removing an encryption key registration on Claude Models on Google Cloud (Anthropic managed) both target `/v1/organizations/external_keys/{external_key_id}`, and the HTTP method decides which happens. A `POST` changes the registration and is checked against `externalKeys.update`. A `DELETE` removes it and is checked against `externalKeys.delete`. Dropping the ID and sending `POST /v1/organizations/external_keys` creates a new registration under `externalKeys.create`. Callers with only the predefined User or Viewer role get an HTTP 403 error on these requests.